**Q: I've run AI governance programs before. My guess is that the ai-governance-legal plugin uses the model inventory to spot systems that never got an impact assessment. Is that what happens?**

Yes. When you share a model inventory or AI system register during onboarding, the `cold-start-interview` skill in Anthropic's ai-governance-legal plugin instructs Claude to note every AI system in production and to cross-reference each one against whether an impact assessment was done for it. The skill puts the result in four words: "Gaps are the backlog." Production systems with no assessment therefore make up the backlog. The inventory doesn't need to be formal, since the interview accepts even a spreadsheet listing what AI you run and where.